Two events are escalated at once and in every case under Anthropic's privacy-legal plugin. If a breach is suspected, Security, the user and the general counsel (GC) are all brought in immediately. If a regulator makes contact, the matter goes straight to the GC and the user. Both rules are marked "Always" in the Escalation table of the "Privacy & Data Protection Practice Profile" template, found in the cold-start-interview skill of the claude-for-legal repository.